**Budget question: how much extra engineering does preserved thinking on Sonnet 5.5 cost a team whose cache discipline is already strict?**

If "strict" means append-only, the answer is nothing extra. Preserved thinking is the Claude API check that keeps a replayed `thinking` block valid only while the conversation before it is unchanged. Prompt caching rewards very nearly the same habit, so a harness that never alters what it already sent meets both. The word to test is "never", because indirect changes count too. A system prompt that renders differently on the next request, or a tool list that grows mid-conversation, alters sent content even though no code edits a message. If those are also stable, there is no additional work to schedule.